An organization that deploys an AI video agent across the whole company may want brand assets, single sign-on (SSO), admin controls and shared credits managed together. One Claude Marketplace listing offers that management in one place and adds optional hands-on support from the vendor's own creative studio. The vendor and product are OpenArt, an AI video agent platform powered by Claude.